An empty search does not prove that a failed upload is gone for good. On Claude Platform, you may list a plugin's newer versions through the Plugins API, see none of your own, and resend, which is the correct step. Should the first attempt turn out to be stored anyway, the plugin carries the same files in two versions. Finding your own version in the list spares the resend, and you proceed with it. Both branches belong to the check that follows a failed Create a version request.